Where did the agent's tool call actually execute? On self-hosted Claude Managed Agents with Docker Compose, each session gets a sandbox container of its own, and a quick check shows whether a command ran there or directly on your machine. Ask the agent to use the bash tool to run `hostname` and report the result. Sandbox execution is confirmed when the answer is a container name beginning with `cma-sandbox-`.